**What does remote_session_not_deletable mean?**

*I'm calling the Compliance API to delete a Claude Tag session and getting a 409 with that error code. Did it partly delete something?*

No, the session was left exactly as it was. A `409` with `remote_session_not_deletable` means the API doesn't delete that session. One example is a session that isn't a Claude Tag session at all. Two situations have a fix. If the session was still starting up when you called, wait and try again later. If HIPAA readiness is enabled for your organization, make the call with a key restricted to that organization. The delete endpoint is in beta and requires the Enterprise plan with the Compliance API enabled.